Declined jobs at a museum-catalog publisher land in a table that a scheduled script sweeps once every half hour. The developer wants another model to pick up entries that claude-sonnet-5-6 refused partway through, and plans to save the handoff value for the next sweep.

A half-hour sweep is too slow. These requests enable Resumable Messages, a beta on the Claude API under the header `resumption-2026-10-08`. When a refusal's `stop_details.resumption.type` is `available_on_other_model`, the response includes a resumption token at `stop_details.resumption.token`. The client copies that value into the `resumption.token` field of the retry request, and the retry has to be sent within 5 minutes.

The handler that receives the refusal should send the retry itself. That request also sets `model` to a model that a fallback credit retry allows and leaves `fallbacks` out.